**What actually gets embedded in contextual embeddings**

With basic RAG (Retrieval Augmented Generation), a chunk is embedded in isolation. Contextual embeddings change the input: the short description that Claude writes for a chunk is prepended to it, and the combined text is turned into a vector. The Python code in the Claude Cookbook contextual retrieval guide of September 13, 2024 separates the two parts with a blank line and stores the result under the key `text_to_embed`.

```python
contextualized_text, usage = self.situate_context(doc["content"], chunk["content"])
text_to_embed = f"{contextualized_text}\n\n{chunk['content']}"
```